Transcripts are the readable data category for prompts and responses in Enterprise Frontier Safeguards (EFS), which is in beta. Each Transcript is a copy of a prompt and its response, and the intended reader is your own team. It is one of three categories that can go into customer-owned storage, a bucket in your cloud account, alongside Sealed Safety Data and Safety Correspondence.